**Which identifier goes where when linking a project to an EFS profile**

Linking an Amazon Bedrock project to a user profile for Enterprise Frontier Safeguards (EFS) involves two identifiers, placed in different parts of a beta request that needs an Organization Admin's credential. The profile is named in the path, so `uprof_011CZkZCu8hGbp5mYRQgUmz9` gives `/v1/user_profiles/uprof_011CZkZCu8hGbp5mYRQgUmz9/providers/aws/bedrock_workspaces`. The project is named in the body by its ARN, for example `arn:aws:bedrock:us-east-1:123456789012:project/proj_abc123def456`, copied unchanged from the AWS response into the field `workspace_arn`.